**Watching and Acting: Two Sides of the MyGeotab MCP Plugin**

The marketplace listing for MyGeotab MCP, a plugin that connects Claude to live fleet data in MyGeotab, describes two kinds of work. One kind is observing a fleet, and the other is acting on what the data shows.

| | Watching | Acting |
|---|---|---|
| What the listing says users can do | Monitor vehicles; analyze trips and driver behavior | Set up zones and rules; acknowledge faults; generate reports |
| Further detail in the listing | Users keep track of safety exceptions, diagnostics, maintenance, EV charging and compliance across the fleet | Users take these steps on live data without leaving the Claude conversation |

A similar contrast shows in the names of the plugin's tools for vehicles, devices, faults and compliance. Four of those names open with "Get": `GetDevicesInformation`, `GetPostedRoadSpeedsForDevice`, `GetHosRuleSets` and `GetEmissionComplianceDeadline`. The other three are built on different verbs: `DecodeVins`, `DismissFaults` and `EmissionEnrollDevices`. Emissions appear on both sides, once in a name about a compliance deadline and once in a name about enrolling devices.

Those seven are part of a list of 24 tools in total. The list also holds tools with broader names, including `Get`, `GetCountOf`, `GetEntity` and `ListEntities`, along with `Add`, `AskDataAgent` and `GetSkill`.